**Missing messages in an investigation on AWS**

A logistics firm runs its dispatch assistant on Claude Platform on AWS. An analyst investigating flagged traffic wants two extra things: a neighboring message that was never flagged, and a flagged one that the app sent with a user profile. Neither can be fetched.

Both results follow from limits in the Safety Cases API (beta), which reads the flagged messages in the Safety Cases that Anthropic sends an organization. On Claude Platform on AWS and on Claude Models on Google Cloud (Anthropic managed), these limits apply to every read. A message is readable only if one of the organization's Safety Cases lists it, which rules out the neighboring message. A message sent with a user profile can't be read through the API at all.

For the user-profile message, the analyst can use its Transcript file in the workspace's Case bucket, if the workspace has such a bucket.